**`latest_version_id` on a Skill object**

`latest_version_id` is a string field of the Skill object in the Claude API, returned for example by `POST /v1/skills`. It holds the ID of the Skill's newest Skill Version. A reference to `latest` resolves to exactly this version. The field is always set, since every Skill holds at least one version.